**Q: `claude-opus-4-8` as advisor: which main models take it, which refuse? Same answer for 4.7?**

The answer is identical for Claude Opus 4.8 and Claude Opus 4.7 (`claude-opus-4-7`). In the beta advisor tool on the Messages API, the main model is called the executor, and it consults the advisor for strategic guidance.

Seven executors accept either one: Claude Opus 4.8, Opus 4.7, Opus 4.6, Sonnet 5, Sonnet 4.6, Haiku 5.5 and Haiku 4.5.

The executors that refuse them are Claude Sonnet 5.5, Sonnet 5.6, Opus 5, Opus 5.5 and Opus 5.6, plus Claude Fable and Claude Mythos at versions 5, 5.1 and 5.2. The Sonnet boundary is easy to miss: Sonnet 5 accepts these advisors and Sonnet 5.5 does not. A refused pairing returns a `400 invalid_request_error` that names both models.